**I attached Anthropic's managed IAM policy to the principal my sandbox worker runs as on AWS. That should be all the permissions it needs, right?**

It covers only part of the requirement. On Claude Platform on AWS, the IAM principal that runs a Claude Managed Agents (beta) self-hosted worker needs two things:

1. The `AnthropicSelfHostedEnvironmentAccess` managed policy, attached to the principal.
2. Two AWS Security Token Service (AWS STS) actions, `sts:GetWebIdentityToken` and `sts:TagGetWebIdentityToken`.

You grant both STS actions in a policy that you write yourself, in addition to attaching the managed policy. The principal in question is the one used by the worker, meaning the process on your infrastructure that claims sessions from the environment's queue and executes tool calls.